**Listing the files of a single Managed Agents session**

A developer who wants to see one Managed Agents session's files can restrict the Files API list to that session. The request has to carry a Managed Agents beta header, and in an Anthropic SDK it goes through the Files beta namespace, such as `client.beta.files` in TypeScript or `client.beta().files()` in Java, with the beta passed in. The parameter that applies the restriction is `scope_id`.